**From first script to archive: a session followed in order**

This walkthrough follows one session on a self-hosted Claude Managed Agents server with default settings.

**The task arrives.** A client asks an agent of multiagent type `multiagent_20261001` to review several hundred documents. The request says nothing about workflows. Dynamic workflows (beta) are on by default, though, and this agent's definition has not turned them off, so it is free to start a run unasked.

**The run begins.** The agent writes a script that starts one agent for each document and merges their results. The server executes the script in the background, and that execution is called a workflow run. If it is the first run on this server, it has a lasting effect even when it fails: releases from before dynamic workflows can no longer start on the database.

**The agents work.** Each agent that the script defines is a thread of the same session. It uses the tools, credentials and permission policies of the session's agent, although the script itself has no way to reach credentials.

**The budget is reached.** The client had set a session budget. Spending does not stop instantly at that amount, because each running agent finishes its current model request. A small budget can be exceeded several times over, and the overrun is smaller when fewer agents work at once.

**The operator closes things down.** Ending the session's runs is not final, since the session's agent can start another. The operator ends the runs, saves the needed files, and then archives the session.